# Design note: one wrapper for user profile action URLs on two platforms

**Goal.** Our service needs a small wrapper around Create Action URL, part of the Claude API's beta user profiles API. It should work against the Claude API and against Google Cloud (Anthropic managed).

**Output.** The endpoint returns a `BetaUserProfileActionURL` object, a URL intended for whoever takes the requested action. In a 200 response we see `url`, holding a link such as `https://platform.claude.com/user-profiles/enrollment/M3J0bGJxZ2ppMnptbnB1`, then `expires_at`, holding a timestamp such as `"2026-03-15T10:15:00Z"`, and `type`, set to `"user_profile_action_url"`. The wrapper returns all three fields, and the calling code delivers `url` to the person concerned.

**Addresses.** The wrapper chooses between two URLs.

Claude API:

```
https://api.anthropic.com/v1/user_profiles/$USER_PROFILE_ID/action_urls
```

Google Cloud (Anthropic managed):

```
https://claude.googleapis.com/v1/projects/$ANTHROPIC_GOOGLE_CLOUD_PROJECT/locations/global/claudeOrganization/invoke/v1/user_profiles/$USER_PROFILE_ID/action_urls
```

The Google Cloud address includes the project, so that configuration needs `ANTHROPIC_GOOGLE_CLOUD_PROJECT` as an extra setting.

**Shared parts.** Both platforms are called with the body `{"action": {"type": "enroll_end_user"}}` and the header `anthropic-version: 2026-10-21`, so the wrapper builds these once.

**Optional headers.** The endpoint accepts `anthropic-version`, `anthropic-beta` and `anthropic-workspace-id`, and marks all three as optional. The first and last are strings, while `anthropic-beta` is an array of AnthropicBeta values. We always send `anthropic-version`, as the example calls for both platforms do. The other two are exposed as wrapper arguments and are omitted from the request unless the caller supplies them.